Priya runs a contract-drafting tool on the Claude Messages API and wants to know how much of each reply's cost goes to the model working through a problem. She has been estimating it from the length of the reasoning text in the response body, and her estimates run low.

The figure she needs is `usage.output_tokens_details.thinking_tokens`. It is the number of output tokens the model generated as internal reasoning, and it includes the delimiter tokens that mark off a thinking block. The count reflects the raw reasoning. The thinking text returned in the body may be a shorter summary, so measuring that text can undercount.

The field defaults to 0 and has a minimum of 0. It may differ from the model's exact generation count by a small number of tokens. The enclosing `output_tokens_details` object can be null, so her code checks for that first.